Every Monday, a regulatory counsel wants a summary of what regulators have published. On a Wednesday afternoon, a colleague hears a rumor of a new rule and asks her whether anything has come out since she last looked.

The `regulatory-legal` plugin in Anthropic's Claude for Legal repository checks regulatory feeds in two ways. The Reg Feed Watcher is a scheduled agent that polls the feeds and writes the Monday-morning digest. For the Wednesday question, the On-demand Reg Check looks at the feeds right away and reports what is new since the last check:

```
/regulatory-legal:reg-feed-watcher
```

The command name matches the scheduled agent's name, but typing it runs the on-demand check. As with everything from these plugins, the digest and the report are drafts that an attorney reviews and verifies.